**How does Claude Tag hand work back on GitLab compared with GitHub?**

*On GitHub I get a draft PR from Claude. What shows up on the GitLab side?*

On GitHub, Claude Tag delivers changes as draft pull requests authored by the Claude GitHub App. On GitLab, Claude hands work back by managing issues and commenting on merge requests through the GitLab API.

The GitLab connector is API-only, and its token does not authenticate git, so pushing to any project over HTTPS fails even with the connector in place. For write access through the API, the token needs the `api` scope, since `read_api` is read-only.